**What are my obligations once an async tool call has its final result? Asking for both stray output and history cleanup.**

With async tools on Claude's Messages API, the final result ends a call that you first answered with `status: "running"`. Two rules apply from then on.

First, send nothing more for that call. If the work produces output afterward, such as a cleanup summary from your build system, drop it.

Second, prune carefully. As long as `messages` contain a later result of the call, they must also contain the call and its first result. You can't keep the outcome while deleting the `tool_use` block or the initial running result. Separately, the tool's definition stays in every later request of the conversation, or the request returns a 400 error.